When a tool on a Model Context Protocol (MCP) server returns an error, the message should lead the agent toward a solution by offering specific suggestions and next steps. Messages written this way are called actionable error messages. The principle is one of the design points, alongside tool naming, context management and the balance of API coverage with workflow tools, in the mcp-builder skill from Anthropic's anthropics/skills GitHub repository.